**`sleep` tool in the async subagents demo**

`sleep` is a trivial client-side tool that takes the place of domain logic in the Claude Cookbook's async subagents demo, which uses the Anthropic Python SDK and `asyncio`. Its one input, `seconds`, is a required integer from 0 to 10. The async handler `dispatch_sleep(block)` runs `await asyncio.sleep(s)` for that many seconds and returns `f"slept {s}s"`.

```python
SLEEP = {
    "name": "sleep",
    "description": "Sleep for the given number of seconds, then return.",
    "input_schema": {
        "type": "object",
        "properties": {"seconds": {"type": "integer", "minimum": 0, "maximum": 10}},
        "required": ["seconds"],
    },
}
```